A refused attempt to create or change a Claude Platform workspace can come from an organization-wide rule. Anthropic turns down any such request that conflicts with the policy that the organization set for Enterprise Frontier Safeguards (beta). When this happens, compare the requested settings with **Policy for new workspaces**, shown in the Claude Console's Data retention page when **Organization** is selected at the top.